**Async LlamaIndex queries inside Jupyter**

Jupyter keeps its own event loop running in the background. When Python code starts a further loop for asynchronous queries, the result is nested event loops, which are normally disallowed. The Claude Cookbook notebook on LlamaIndex's `RouterQueryEngine` with Claude, dated March 1, 2024, gets around this restriction with the `nest_asyncio` module. Code that runs outside a Jupyter notebook does not need these two lines:

```python
import nest_asyncio
nest_asyncio.apply()
```